The `/v2` suffix is part of the module path of the Anthropic Go SDK used for Claude Managed Agents. It appears in the install command and in the import paths, including the `option` package, which supplies client options such as `WithAPIKey`.

```bash
go get github.com/anthropics/anthropic-sdk-go/v2
```

```go
import (
    "github.com/anthropics/anthropic-sdk-go/v2"
    "github.com/anthropics/anthropic-sdk-go/v2/option"
)
```

Code refers to the first import as `anthropic` and to the second as `option`.